Each Monday, an analyst at a ski resort operator retypes Claude cost totals from claude.ai into the company's data warehouse. The developer who owns the warehouse wants that chore gone.

The totals come from project tags, the labels that a Claude Enterprise organization puts on claude.ai projects, such as the tag key `cost_code` set to `CC-2075`. Viewing them on the spend by project or tag page in claude.ai is one option. The organization can also get usage and cost by project and by project tag from its own systems, which suits a warehouse load.

One difference needs planning for. The spend page's totals already count tags on chats and sessions. A report in the company's own systems can be made to include those too, and the developer should do so if it is to be compared with the page. The Admin API for project tags is in beta for eligible Claude Enterprise organizations.